Every morning a small bakery owner fired one-line requests at Claude, took whatever came back, and closed the tab. He wondered whether people who got more skilled with it worked differently.

According to Anthropic's AI Fluency Index (February 2026), which studied Claude.ai conversations, the most common way AI fluency shows up is augmentative. The term means treating AI as a thought partner instead of delegating the work entirely. Conversations of that kind displayed more than double the number of AI fluency behaviors found in quick, back-and-forth chats. For the baker, working augmentatively would mean thinking through a seasonal menu or a pricing change together with Claude, reacting to its suggestions and adding what he knows about his customers, rather than handing over the whole job and accepting the result unread.